Customer-managed encryption keys (CMEK) with AWS KMS are put to use in Claude after the key has been created in AWS, and the procedure depends on the product. Claude Platform has three stages: add the key, verify it, and attach it to a workspace. Claude Enterprise has no workspace attachment stage, because CMEK there covers the whole organization, and an organization can add only one key.